An agent in a Managed Agents session on Amazon Bedrock (Claude API beta) sees a label for each memory store that the session attaches. Several stores may carry the same label, because it doesn't have to be unique. It needs at least 1 character, allows at most 255, and excludes control characters. That label is the `name` body parameter of `POST /anthropic/v1/memory_stores`, for example `"User Preferences"`.